**"Give Claude an outcome, not instructions"**

"Give Claude an outcome, not instructions" is lesson 28 of AI Fluency for Scientists (beta) on Claude Academy. It contrasts two ways of asking. Given steps, Claude does the job the way you would, so you get your own method done faster. Given the outcome you want, together with a clear picture of success, Claude can choose a method that you might not have thought of.